# Letter to a Colleague Retiring a `curl` Script for Scanned Documents

Hi Priya,

Your script base64-encodes a PDF, splices the result into hand-written JSON, and then digs the answer out with `jq`. The Anthropic CLI, `ant`, covers all three steps in one Claude API call:

```sh
ant messages create --model claude-opus-5-6 --max-tokens 1024 \
  --message '{role: user, content: [
    {type: document, source: {type: base64, media_type: application/pdf, data: "@./scan.pdf"}},
    {type: text, text: "Extract the text from this scanned document."}
  ]}' \
  --transform 'content.#(type=="text").text' -r
```

Look at `data: "@./scan.pdf"` first. That is an `@file` reference. Inside a structured flag value like `--message`, or inside a body on stdin, `ant` swaps a string that starts with `@` for the contents of the named file. Keep the quotes around it. There is a gap to remember for other commands: in a stdin body, some nullable strings nested in an object, `agent.system` on `beta:sessions create` among them, are not loaded, and the path is sent as ordinary text.

Your encoding step can go, because `ant` base64-encodes binary files automatically. If you ever want to decide the treatment yourself, `@data://` in place of the plain `@` forces base64, and `@file://` forces text.

The last line replaces `jq`. `--transform` takes a GJSON path, and `-r` prints the string without quotes. Your old filter took the first content block. Please don't carry that over: the first block of a response from `claude-opus-5-6` can be a thinking block, so the path above picks the block whose `type` is `text`.

Best,
Dan